**`new_tokens` on `RefreshOnHoldError`**

`new_tokens` is an attribute of the error raised by `refresh_connection()` in Anthropic's Python refresh sample for Linked billing (Claude Platform OAuth, beta).

```python
class RefreshOnHoldError(Exception):
    """The refresh token must not be sent again. Don't catch this to try again.

    If new_tokens is set, only the write failed: store those tokens.
    """

    new_tokens: ConnectionTokens | None = None
```

When it is set, the refresh succeeded and only the write to your secret store failed, so save what it holds. The sample retries a failed write without refreshing a second time. TypeScript, Java and PHP spell it `newTokens`; C# and Go use `NewTokens`.